**A colleague told me that a revoked MCP tunnel connect token is always dead after five minutes, no exceptions. Is that right for Claude Enterprise?**

There is one exception. The figure of about 5 minutes is how long the already-open connections of a revoked connect token can last in normal conditions. During an outage of Anthropic's token check, those open connections end within 1 hour instead.

Both numbers apply only to connections that existed at the time of the revoke, because a revoked token can't open new ones. For the length of either window, whoever holds the token can take requests meant for your MCP servers, and those requests can fail. The holder can't read them with only the token.